**Total beginner with the Anthropic Python SDK: `response.content` isn't a plain string. How do I get at the words Claude wrote?**

A Messages API response holds content blocks in `response.content`, and each block has a `type`. Filter for `type == "text"` and take the first match:

```python
text = next((b.text for b in response.content if b.type == "text"), "")
print(text[:200])
```

The generator keeps only text blocks, `next` returns the first one's `text`, and the trailing `""` is the fallback when no text block exists. `response` is the result of `client.messages.create(...)`. That expression returns the first text block alone. To print every text block, loop instead:

```python
for block in response.content:
    if block.type == "text":
        print(block.text)
```